An organization owner in a Claude Enterprise organization may create an Enterprise Admin API key, within two limits: the selectable scopes are Compliance API scopes only, and the key has to be for the owner's own organization. A primary owner, the other role allowed to create such a key, can select any scope. Without one of these two roles in the organization, a person doesn't meet the requirement for creating the key.